Finance analyst Mei finds a spreadsheet of everyone in the company's Claude organization on a shared drive. It has no date or author, and she needs to know how old it might be before using it for seat planning.

The Claude Compliance API can narrow this down. Its activity feed records `org_members_exported` when the organization's members list is exported as CSV. A developer on her team can fetch those records:

```
GET /v1/compliance/activities?activity_types[]=org_members_exported
```

This activity carries only the common fields: `type`, `actor`, `id`, `created_at`, `organization_id` and `organization_uuid`. Mei can read `actor` and `created_at` to see who ran each export and when. No field holds the file's name, its rows or a member count, so the record cannot tie one specific export to the spreadsheet. She would confirm that link with the person shown in `actor`.